Honk, Spotify's agent for code changes and other tasks, is "architecturally fairly simple" according to Niklas Gustavsson: it is the Claude Agent SDK running in a Kubernetes pod, with access to a set of tools. Before Honk V2 those tools were predefined, an allowlisted set that Spotify trusted to give to the agent. Gustavsson, the company's Chief Architect and VP of Engineering, said users can now add their own tools, which means the agent can use any of Spotify's internal tools.